Priya runs a four-person valuation team at a boutique advisory firm. Her analysts already use Cowork in the Claude Desktop app, but each one keeps a private file of long prompts explaining how to lay out a model or a research note, and they paste them in every morning.

Anthropic's financial services plugins fit this team. They are a set of open-source plugins that extend Cowork with specialized capabilities for financial services work, including financial modeling, equity research, investment banking, and private equity. Priya adds the GitHub repository `https://github.com/anthropics/financial-services` to Cowork as a marketplace and installs the financial analysis plugin first. One of her analysts prefers working in Claude Code, and he is covered too, because the same plugins also work there. A qualified professional should always review AI-generated financial analysis before anyone uses it to make decisions.